# Worked example: a green pipeline that stopped running tests

This walkthrough follows `test-failures.md`, the fictional example triage reference in Anthropic's On-Call Kit (anthropics/oncall-kit), through a hypothetical report that says "tests not running".

**Matching the symptom.** The reference lists four symptoms: failures across unrelated PRs, tests that should run silently not running, one test flaking at an elevated rate, and results that are green locally but red in the pipeline or vice versa. This report is the second one, the coverage gap described as "the quiet one".

**Confirming it.** The silent-skip check diffs the tests executed on the last good build against those executed on the current one. Suppose the current set is smaller and the pipeline is still green. The reference reads that as a skip or filter bug rather than a test bug.

**Looking for precedent.** Before theorizing, the responder checks `lessons.md` for entries tagged `#test-failures`, because the reference holds that the same three causes account for most repeats.

**Choosing a step.** Suppose a skip or filter config changed in the same window. The example correlation table pairs that change with a dropped executed-test count and says the filter is usually over-matching. The step is to propose reverting the filter change and to verify that the executed count recovers. The row's fictional provenance is *seen 3×: INC-101, INC-118, INC-131*.

**Watching the result.** A filter or config revert is expected to resolve in about 30 minutes. If the executed count has not recovered by then, the hypothesis is wrong, and triage goes back to the first checks with the skip-set ruled *in* rather than out.